Hana, a graduate student, writes careful numbered instructions whenever she asks Claude for help choosing research candidates. The results arrive quickly, but they look just like what she would have produced herself, and she had hoped for a fresh idea.

The cause is the form of her request. The Claude Academy course AI Fluency for Scientists (beta) teaches that Claude, when given steps, does the job the way you would, so you get your own method done faster. When it is given the outcome you want, together with a clear picture of success, Claude can choose a method you might not have thought of. To leave room for a better approach, Hana can drop the numbered procedure, describe the result she is after and say how she would recognize success.